# Setting Up LlamaIndex in Python to Use Claude Opus 5.5

These steps prepare a Python notebook for building LlamaIndex agents on Claude. They follow the Claude Cookbook's "ReAct agent" notebook, published March 2, 2024.

**1. Install three packages.** `llama-index` is the framework itself, `llama-index-llms-anthropic` lets Claude serve as the LLM, and `llama-index-embeddings-huggingface` supplies the embedding model.

```python
%pip install llama-index
%pip install llama-index-llms-anthropic
%pip install llama-index-embeddings-huggingface
```

**2. Allow async code in the notebook.** llama-parse is async-first, and running async code inside a notebook requires `nest_asyncio`.

```python
import nest_asyncio
nest_asyncio.apply()
```

**3. Provide your Claude API key.** It goes in the environment variable `ANTHROPIC_API_KEY`. Replace the placeholder with your own key.

```python
import os
os.environ["ANTHROPIC_API_KEY"] = "YOUR Claude API KEY"
```

**4. Create the two models.** The `Anthropic` class comes from `llama_index.llms.anthropic`, and the model ID `claude-opus-5-5` selects Claude Opus 5.5. Embeddings come from a separate Hugging Face model, `BAAI/bge-base-en-v1.5`.

```python
from llama_index.embeddings.huggingface import HuggingFaceEmbedding
from llama_index.llms.anthropic import Anthropic

llm = Anthropic(model="claude-opus-5-5")
embed_model = HuggingFaceEmbedding(model_name="BAAI/bge-base-en-v1.5")
```

**5. Register both models in `Settings`.** The same object holds the chunk size, which is 512 in this setup.

```python
from llama_index.core import Settings

Settings.llm = llm
Settings.embed_model = embed_model
Settings.chunk_size = 512
```

Keep the `llm` variable in scope after step 5, because the notebook also passes it directly, as `llm=llm`, when it creates each agent.